"A connection works in one channel but not another" is an entry on Claude Tag's troubleshooting page. The likely cause it gives is that the connector doesn't apply to the failing channel, or that the bundle holding the connector doesn't. An admin can check by opening the failing channel's page from the **Channels** tab under **Claude's access** and looking for the connector in its **Claude's access** table.